Skills over MCP is a beta feature, announced by Anthropic on November 24, 2026, that lets an MCP server deliver skills alongside its tools. During the beta, it isn't available in Claude Code used through cloud platforms, claude.ai/code, or the SDKs. It is in beta in Claude Code v2.1.331 or later in the terminal and the Desktop app's Code tab.